**Annotated listing: a newsroom editor agent in Terraform**

This fragment uses the Anthropic Terraform provider to define a Claude Managed Agents editor that delegates to three subagents. A deployment runs the editor. Unrelated arguments are omitted.

```hcl
resource "anthropic_beta_agent" "editor" {
  multiagent = {
    multiagent_20261001 = {
      subagents = {
        enabled = {
          predefined_agents = [
            { agent = { id = anthropic_beta_agent.checker.id } }, # 1
            { agent = { id = anthropic_beta_agent.stylist.id, version = 4 } }, # 2
            { self = {} }, # 3
          ]
        }
      }
    }
  }
}

resource "anthropic_beta_deployment" "nightly" {
  agent = { agent = { id = anthropic_beta_agent.editor.id, version = anthropic_beta_agent.editor.version } } # 4
}
```

1. The checker entry gives only an `id`. It receives the checker's latest version on the first apply and keeps that version when the checker is updated. It takes the latest version again whenever its position in the list changes, as it would if someone inserted an entry above it.
2. The literal `4` pins the stylist to version 4. Writing `version = anthropic_beta_agent.stylist.version` would make the entry track the stylist, so that the apply that changes the stylist also updates this list.
3. `{ self = {} }` names no other agent. It allows the editor to hand work to copies of itself.
4. A deployment's `agent` argument names an agent and, optionally, a version. Because `version` references the resource attribute, an apply that changes the editor moves the nightly deployment to the new version too.

Entries that name an agent in `workflows.enabled.predefined_agents`, the list of agents that a workflow can use, follow the same version rules as lines 1 and 2.